**Half the code for the same Claude calendar agent**

A Python calendar agent on `claude-opus-5-6` is asked to check Monday, March 30, 2026 and book a one-hour planning session free of conflicts. Written by hand, it has a `while` loop over `stop_reason` and JSON schemas stored apart from the tool logic. A second version gives the same reply, noting the 2pm to 3pm meeting and scheduling 10am to 11am, in about half as many lines. It drops the manual loop and places the schema beside the function that implements the tool. That shorter version uses the Claude SDK tool runner, `client.beta.messages.tool_runner()`, from the beta namespace.